**Hosting plugin zips over HTTPS for Claude Desktop on 3P**

An organization can serve plugins to Claude Desktop on 3P (third-party deployments) as zip files over HTTPS. The zips and the `marketplace.json` manifest have to share one origin, and the firewall must allow that host, which is also the only host that receives a credential. The manifest is registered in `allowedPluginMarketplaces` with a `source` of `url`. Inside it, every plugin is described by its zip's `url` and `sha256`, a listing called an `archive`.